A technical writer, Farah, wants Claude Code to edit her project's top-level `docs` folder freely. A teammate suggested adding `Edit(/docs/**)` to the project settings, and she hesitated. The leading slash might mean a `/docs/` folder at the root of the disk, or, since the settings file sits in `.claude`, it might mean `.claude/docs/`.

Neither reading is right. In project settings at `.claude/settings.json`, Claude Code anchors a single-slash pattern at the primary working directory. `Edit(/docs/**)` matches edits in `<primary working directory>/docs/`. It doesn't match `/docs/` at the filesystem root, and it doesn't match `<primary working directory>/.claude/docs/`.

The teammate's rule is the one Farah wants:

```json
{
  "permissions": {
    "allow": ["Edit(/docs/**)"]
  }
}
```

Had she meant the folder at the root of the disk, the pattern would need two slashes, as in `Edit(//docs/**)`.